**Q: PayPal syncs into my QuickBooks automatically. What does that mean for the month-end reconciliation?**

The main risk is counting the same money twice. The month-end-prep skill in Anthropic's small-business plugin (anthropics/knowledge-work-plugins) warns that when the PayPal-QuickBooks auto-sync is enabled, PayPal transactions already appear in the QuickBooks register, the line-item list of the month's transactions. They must not be double-counted during reconciliation, which is Step 3 of the skill.

To guard against that, the skill tells Claude to run a check before matching: look at the QuickBooks deposit lines and see whether they have "PayPal" in the account or in the memo.